**A four-session study plan for OpenTelemetry on Claude Platform**

Claude Platform documents OpenTelemetry tracing in five pages: an overview, a page on SDK tracing, a page on API tracing, an API reference for telemetry destinations, and a span reference. This plan is for an application developer who will trace from a Claude SDK, so it spends its time on three of the five.

**Session 1: concepts.** Read the overview at `https://platform.claude.com/docs/en/manage-claude/opentelemetry.md`. Take notes on what SDK tracing covers compared with API tracing, then on the content modes and the limits that come with them. The token counting rules are on the same page, as are example traces. Save one example trace for session 3.

**Session 2: setup.** Move to `https://platform.claude.com/docs/en/manage-claude/opentelemetry/sdk.md`. The install command depends on the language, so copy the one for your own SDK. Work through the tracer provider setup next, and finish by listing the SDK options and the environment variables that the page gives.

**Session 3: spans.** Open the span reference at `https://platform.claude.com/docs/en/api/opentelemetry/spans.md` beside the example trace that you saved. Pick one span and look up four things about it: its name, its parents, its children and its attributes. Repeat the exercise for a second span.

**Session 4: review.** Without the pages open, say where each of these lives: a content mode's limit, an environment variable for SDK tracing, and a span's attribute. The answers are the overview, the SDK tracing page and the span reference, in that order.

The two remaining pages, on API tracing and on telemetry destinations, become relevant when the team adds a destination through the Admin API or the Console.